**Q: Can I set up Claude Enterprise access as simple levels, like high, medium and low, with each person on one level?**

Yes, that's the tier-based role pattern, one of four common ways to plan custom roles on Enterprise plans. You define distinct tiers: "Full Access" containing all features, "Standard Access" containing most of them, and "Restricted Access" containing a minimal set. Each member is then placed in exactly one group, and that group is assigned to one tier. This differs from the base plus additive pattern, which is the recommendation for most organizations and has members join several groups to layer features. Whichever tier grants a feature, that feature also has to be enabled at the organization level.